Meera runs an event-planning assistant, and when long chats are condensed she wants the summary to keep vendor names and dates. Her settings page has a text box for summary guidance that staff sometimes leave blank.

With `BetaCompactionConfig` in the Claude beta Messages API, which compacts a conversation into a signed `compaction` block, the summarization prompt is the server's own unless `instructions` are given. Given `instructions` replace the server's prompt for that request. They are not appended to it, so Meera writes them as a complete summarization prompt. Since the replacement covers one request, she includes them each time she wants them used.

The blank text box is handled too. An `instructions` value that is empty or only whitespace counts as absent, and the server's own prompt applies.